**Q: I assume Claude Code's `/diff` pane shells out to git as soon as I launch a session, so it knows which repo I'm in. Is that right?**

No. The diff mod, the plugin built into Claude Code that provides the `/diff` pane, runs no git at the session's start. At that point it only asks `vcs.detect` for the git root and remembers the answer.

Git first runs when something needs the repository: either you type `/diff`, or the first edit that may open the pane comes. The mod then runs one `git rev-parse` at the root that `vcs.detect` named at the start. The result is kept even when the answer is "no repository", and it stays until `/clear` or `/resume` forgets it.